**Stopping a plugin from running the model's call early**

A plugin that a person installed in Claude Code should not carry out the model's call before the permission check allows it. Repeating a remembered model call is therefore refused, and so is writing or naming a settings file or writing a listed mod. The refusal covers `$.tool.call` and `$.mcp.call` as well as `fs.write`, `process.run` and `process.spawn`. Removing, renaming or copying a file through `$.fs.remove`, `$.fs.rename` or `$.fs.copy` counts as `fs.write` for every changed path, and the plugin's Write, Edit or NotebookEdit gets a second look at `tool.run`. The built-in sec-default mod applies these checks to the `user` tier.